Suppose a Mac once ran a VPN client that has since been disconnected or removed, and now Claude Code can't connect while `curl` still reaches `api.anthropic.com`. The VPN may have left a routing rule or tunnel interface in place. The fix on macOS is to open System Settings and remove the network extension that belonged to the VPN. To check for leftover tunnels, run `ifconfig` and look for stale interfaces named `utun`.